**Q: Why would a new model release matter so much to a company like Cursor? I'd have thought they build their own features.**

Co-founder Michael Truell's explanation, given in a Q&A with Anthropic, is that a lot of the capability to take action and handle whole tasks now arrives inside the models themselves. For that reason, he said, "each release is a moment where new things become possible in the product." He also pointed to a recent trend: over the 12 months before the interview, the models had become capable enough to do longer and longer range work. Truell called that development "really consequential" for Cursor, the AI coding platform he co-founded.